**The row of plus signs between analyses**

A line of 80 plus signs marks the end of each stakeholder analysis in the output of the Claude Cookbook's parallelization example. It comes from a short Python loop in the "Basic workflows" notebook of December 19, 2024, whose code is a demonstration sample and not for production:

```python
for result in impact_results:
    print(result)
    print("+" * 80)
```

The loop runs right after the concurrent LLM calls, in which `parallel()` receives the prompt beginning "Analyze how market changes will impact this stakeholder group." along with the `stakeholders` list and assigns its results to `impact_results`.